**Q: The MCP verification challenge is just a tiny nonce, not a real event. Can I send it with a plain HTTP client and pass the endpoint's response back for debugging?**

Neither is allowed under the MCP Events extension (SEP-3415, created 2026-10-05, Final). The verification POST, which asks a webhook callback URL to echo a nonce, MUST use the same path hardened against server-side request forgery (SSRF) as event deliveries. That means validating the resolved IP at delivery time and never following redirects. The POST SHOULD also be rate-limited per destination host.

Failures surface only through the `lastError` category `challenge_failed`, never through raw endpoint responses. `lastError` is a server-generated category string that must not contain response bodies, headers or status lines, so that nobody can use your server as a response oracle for attacker-chosen URLs.